**matcher, if and /hooks**

`matcher` is the field in a Claude Code PreToolUse hook configuration that picks the tool to watch, as in `"matcher": "Bash"`. PreToolUse is the event that fires before a tool call. An optional `if` field on the hook narrows it to a specific command:

```json
"if": "Bash(curl *)"
```

Once the configuration is saved in a settings file, running the `/hooks` command checks that the hook is registered.